Tomasz, a build engineer, is writing a bash hook for his Claude Code plugin. His settings file has key-value options at the top and free-form notes below them, and he wants only the options.

That top block is YAML frontmatter, the lines between two `---` markers at the start of a `.local.md` settings file such as `.claude/my-plugin.local.md`. The plugin-settings skill in the plugin-dev toolkit (anthropics/claude-plugins-official) extracts it with `sed`:

```bash
FRONTMATTER=$(sed -n '/^---$/,/^---$/{ /^---$/d; p; }' "$FILE")
```

Here `$FILE` holds the path of the settings file. The command selects the range of lines between the `---` markers, deletes the marker lines themselves and prints what remains. Tomasz ends up with lines such as `enabled: true` in the `FRONTMATTER` variable, and his hook can then read individual fields from it.